**`@beta_tool(eager_input_streaming=True)` and the TypeScript equivalents**

`@beta_tool(eager_input_streaming=True)` is how the Python Claude SDK's tool runner (beta) passes the eager flag through, so that the tool's input streams unbuffered on streamed requests. In TypeScript, `betaZodTool()` and `betaTool()` accept it as an option starting with `@anthropic-ai/sdk` 0.136.0. Earlier versions need the field added by spreading the tool:

```typescript
const tool = { ...betaZodTool({...}), eager_input_streaming: true }
```

With the flag on, the API no longer validates the input, and `betaTool()` does not validate it either.